**Q: What do I need, and in what order, before I can use Workday Developer Agent from Claude Code?**

A Workday Developer Platform account is required for the Workday Developer Agent plugin. With that account, setup has three steps:

1. Download the Workday Developer CLI (`wdcli`) from the Workday Developer Portal, install it, and sign in.
2. Install the Workday Developer Agent extension in VS Code or Cursor, and sign in there as well.
3. Install the Workday Developer Agent plugin in Claude Code.

Note that you sign in twice, once for `wdcli` and once for the IDE extension, and the Claude Code plugin goes in last.